To keep a homework-help agent on two approved reference sites, an ed-tech developer wrote firewall rules on the servers where she hosts the agent's sandbox. The agent still quotes pages from all over the web.

Claude Managed Agents runs `web_search` and `web_fetch` on Anthropic's servers, and self-hosted environments do not limit what these tools can reach. Environments with `unrestricted` networking do not limit them either. The control that holds in any environment is a domain list on the tool's own `configs` entry in `agent_toolset_20260401`: `allowed_domains` (only these hosts) or `blocked_domains` (never these hosts), never both on one entry. Each tool has a separate list, so she sets both:

```json
{
  "type": "agent_toolset_20260401",
  "configs": [
    {
      "type": "web_search",
      "name": "web_search",
      "enabled": true,
      "allowed_domains": ["docs.example.com", "arxiv.org"]
    },
    {
      "type": "web_fetch",
      "name": "web_fetch",
      "enabled": true,
      "allowed_domains": ["docs.example.com", "arxiv.org"]
    }
  ]
}
```